Tunde's log says that Anthropic is handling repository access for a data analyst's session, yet git is still turned away. He assumed that once access was being handled, nothing else could block it.

He operates runners for a Claude Code self-hosted environment, which executes cloud sessions inside your network and is in public beta on Team and Enterprise plans. The runners use the Anthropic git proxy (`--use-anthropic-git-proxy`), which routes a session's clone, fetches and pushes through Anthropic. A session that Anthropic serves can still be refused, for example when organization policy denies git access for the session, or when the session isn't authorized for the repository.

In that case the runner's log has a line containing:

```
remote: access denied by the git proxy
```

Tunde should read that line to the end, because the rest of it says why access was denied.